While testing a live-captioning tool for town council meetings, a civic-tech volunteer sees the server periodically send a small message numbered 12 that contains no captions. She asks whether her code can ignore it.

It cannot. In Zoom RTMS, which streams meeting media over WebSockets, msg_type 12 is a Keep Alive Request, the server's heartbeat ping. The RTMS connection reference in the Zoom Plugin, a partner-built Claude plugin in Anthropic's knowledge-work-plugins repository, states that the heartbeat is mandatory: the client must answer with a Keep Alive Response, msg_type 13. The reference code echoes the request's `timestamp`:

```javascript
ws.on('message', (data) => {
  const msg = JSON.parse(data);

  if (msg.msg_type === 12) {  // Keep Alive Request
    ws.send(JSON.stringify({
      msg_type: 13,  // Keep Alive Response
      timestamp: msg.timestamp
    }));
  }
});
```

The media server tolerates 65 seconds of keep-alive lapse before it times out.